Someone who belongs to a group only through a nested group in the identity provider is not counted when a skill is shared with that group, because membership must be direct. As a group's membership changes, access to the skill changes with it. These rules govern skill sharing with groups on Claude Enterprise, a beta announced August 13, 2026, where the groups available for sharing are the organization's existing ones.